A browser pointed at a self-hosted Claude Managed Agents server can get a webpage without presenting any credential, provided it can reach the address and port used for API requests. That page is the console, which is on unless you have turned it off. Being able to open it grants no ability to act: a person has to sign in with your identity provider before doing anything there.